# How to import claude.ai chats into Claude Desktop on 3P by signing in

Claude Desktop on third-party (3P) runs against your organization's own inference provider. Its **Import from Claude** wizard can copy your claude.ai chats and projects into the app. The wizard's first step, **Chats**, offers two routes: sign in to claude.ai from the wizard, or download an export from claude.ai and pick the file. Signing in is the recommended route, and these steps follow it.

The wizard is off by default, so your administrator must have set `claudeAiImport` with `enabled` set to `true`. For a Team or Enterprise workspace, an owner must also have enabled member data export, which a HIPAA-ready organization can't do. Members of an organization that uses customer-managed encryption keys can't import by signing in.

1. Go to **Settings > Import & export** and click **Import…**.
2. Click **Sign in to claude.ai…**. Your browser opens claude.ai, where you sign in if prompted.
3. Pick your organization if your account belongs to more than one.
4. Click **Authorize** on the card that says Claude Desktop Import would like to connect to your account. This grants one permission only: a one-time export of your own data.
5. Return to Claude Desktop and click **Fetch export**. The wizard asks claude.ai for the export, downloads it, and displays what it found, for example 7 chats and 1 project.
6. Click **Continue**. The next step covers local sessions on this machine, and you can skip it if you don't need them.
7. Read the summary on the **Review** step, which is step 3. It lists what will be added.
8. Click **Import** to copy everything into your local session store.